Two developers on one project compare notes. Kenji opens Claude Code in his terminal and Claude gets going with few questions, while Ola's terminal session doesn't start that way. Neither remembers changing a setting.

Their Claude Code versions and plans are the first things to compare. With Claude Code v2.1.283 or later, auto mode is the built-in starting permission mode for interactive terminal and VS Code sessions. In auto mode, a classifier model reviews actions instead of the user. On versions before v2.1.283, auto mode is the built-in starting mode only on Pro, Max, Ultra, and Team plans. If Ola runs an older version on a plan outside that list, her sessions don't begin in auto mode by default. Settings can also change the starting mode, auto mode requires a supported model, and an organization can turn it off.